# Worked example: following "Roll a d20" through an Agent Skill

A project opened in VS Code with GitHub Copilot contains an Agent Skill named `roll-dice`. Its `SKILL.md` file has a description that covers requests to roll a die, and a body. The body is the part below the frontmatter, and it holds the instructions that the agent follows once the skill activates. Here it gives two command templates and says to replace `<sides>` with the number of sides on the die:

```bash
echo $((RANDOM % <sides> + 1))
```

```powershell
Get-Random -Minimum 1 -Maximum (<sides> + 1)
```

**The request.** The user opens the Copilot Chat panel, picks **Agent** mode from the mode dropdown at the bottom of the panel, and types "Roll a d20".

**Activation.** The agent matches the request to the description of `roll-dice` and loads the full `SKILL.md` body into context.

**Execution.** The agent carries out the body's instructions and adapts them to what was asked. A d20 has 20 sides, so the bash template becomes:

```bash
echo $((RANDOM % 20 + 1))
```

In PowerShell the same substitution gives:

```powershell
Get-Random -Minimum 1 -Maximum (20 + 1)
```

A standard die would have put 6 in place of `<sides>`. Before running the command the agent may ask for permission, which the user allows. The result is a random number between 1 and 20.

**A different ending.** Models differ in how reliably they use tools. Some follow skill instructions and run commands consistently, and others may try to answer on their own. If the agent replies without running a terminal command, the user can try selecting a different model from the model dropdown.